One request per hour is all that a ferry operator's sync script makes against its Claude activity log. It stores the response and declares itself up to date. On busy days the newest events are absent from the report, although the developer had heard that the feed loses nothing.

The Activity Feed of the Claude Compliance API returns every activity at least once only for a correctly paginated traversal. A page holds at most 5,000 activities, and while `has_more` is `true`, newer pages remain unread. The script has to loop, pass the opaque cursor unchanged, and save it at the end:

```text
cursor = stored_cursor
loop:
  page = GET /v1/compliance/activities?before_id={cursor}&limit=5000
  store(page.data)
  if page.first_id is not null:
    cursor = page.first_id
  if not page.has_more: break
persist(cursor)
```

Retries can repeat records, so `store` should deduplicate on the activity `id`.